`videosdk-zoom-ui-toolkit-web` is the official Zoom repository that provides a prebuilt video chat UI for the Zoom Video SDK. Zoom pairs this UI Toolkit with four samples: `videosdk-zoom-ui-toolkit-react-sample` for React, `videosdk-zoom-ui-toolkit-javascript-sample` for vanilla JavaScript, `videosdk-zoom-ui-toolkit-angular-sample` for Angular and `videosdk-zoom-ui-toolkit-vuejs-sample` for Vue.js. All five are listed by the Zoom plugin in Anthropic's knowledge-work-plugins repository among Zoom's official Video SDK samples.